**Code review question: we save the `scope` that Claude's token endpoint returns and echo it back when refreshing. Sound?** *We also assert that it equals what we requested.*

Both steps break on a `billing:attribution` connection, the kind that bills a customer's Claude organization through Claude Platform OAuth (beta).

The assertion can never pass. Whether you requested `billing:attribution` or `billing:attribution offline_access`, the response's `scope` field always reads `workspace:inference`, on the code exchange and on refreshes alike.

Echoing it fails as well, because a refresh of a billing connection must not include a `scope` parameter with any value. The token endpoint answers such a request with `invalid_scope`. Send only `grant_type=refresh_token`, the `refresh_token`, and your client authentication parameters.